# What `/auto-mode-setup` reads from your machine

Claude Code's `/auto-mode-setup` command studies a project and your recent sessions in it, then proposes entries for `autoMode.environment`, the list that tells the auto mode classifier what infrastructure to trust. Rule entries sometimes appear in the proposal too. An accepted draft is saved to `~/.claude/settings.json`.

Questions come before any scanning. When that settings file already contains `autoMode` entries, the first question is whether to add to your environment list or replace it. Rules you wrote survive either choice. The `"$defaults"` string, which pulls in the default entries, is treated differently: adding keeps it in the `environment` list, while replacing drops it, and you have to put it back yourself if you want the defaults. Claude Code next asks how you use the project and offers two optional scans.

Three groups of sources are always part of the scan:

- The project's `CLAUDE.md`, `README.md`, config files, and git remotes.
- Your existing `autoMode` and `permissions.allow` settings.
- Hosts, buckets, and command names taken from commands Claude ran in your recent sessions in this project. Your own messages are never read.

Each optional scan contributes one more source. The shell history scan takes the first word of each command. The home directory scan gathers the remote hosts and names of the repositories found there.

If you prefer to write entries by hand and want the command gone, along with the dialog that offers to run it, put this in `~/.claude/settings.json`:

```json
{
  "skillOverrides": {
    "auto-mode-setup": "off"
  }
}
```

Setting `disableBundledSkills` does not have this effect, because `/auto-mode-setup` is a built-in command and not a bundled skill.